A stationery store manager has one shelf that barely sells and another whose sales slip each month. The retail boutique example of the content-strategy skill, in Anthropic's Small Business plugin, covers both cases under "Reposition / pause".

For the low earner, vintage hats at only 3% of the sample boutique's revenue, the brief lists three options. The owner can bundle hats with the bestselling leather jackets ("Complete the look"), offer 20% off to test demand, or pause them until the holiday season for Christmas styling posts. For the declining category, vintage accessories, falling 8% month-over-month, it suggests bundling or pausing until Q4.

These are presented as options in a brief that goes to the owner for approval. The manager can weigh a bundle, test discount or pause for the first shelf, and a bundle or pause for the second.